**A placeholder that was never changed**

A server API key left at its sample value is public knowledge, so treat it as possibly misused: inspect your agents and vault credentials for changes, and revoke any unfamiliar environment key. It also prevents the new release of self-hosted Claude Managed Agents from starting after an upgrade from 0.17.0 or earlier. With no session active, give the running release a key from `openssl rand -hex 32`; clients that aren't updated receive `401` after the restart. The value to look for is `<pick-a-strong-server-api-key>`.